For each architecture firm it serves, a floor-plan research product launches an agent in a sandbox. The developer hesitates to place her server's own credential there, because it's able to charge any firm.

Linked billing, in beta on Claude Platform, has an alternative: a customer's own access token, which can bill only that customer and expires within 1 hour. Two situations call for billing this way:

* Code that you don't fully control calls Claude for a customer, as her sandboxed agent does.
* You want every billed request to use the customer's own access token.

In either one, turn on **Offline access** on the app's **Permissions** tab in the Claude Console, so that the app can ask for refresh tokens. An app that bills only with the operator service account's own credential leaves it off.